Yuki consults for several clients, and each one keeps its catalog of Claude Code add-ons somewhere different: one on GitHub, one on its own git server, one in a folder, one as a file on a website. She expected to learn four procedures.

A single command covers them all. In a Claude Code session, `/plugin marketplace add` followed by a source registers a plugin marketplace. The source can be a GitHub repository, a git repository on any host, a local directory or file, or the `https://` URL of a hosted `marketplace.json`:

```text
/plugin marketplace add https://example.com/marketplace.json
```

`/plugin market` works as a shorter form of `/plugin marketplace`, and from the shell, `claude plugin marketplace add` takes the same sources. To confirm that an add worked, Yuki runs `/plugin` in a session and looks for the marketplace on the **Marketplaces** tab.